Two sister companies share one developer, who set up upload screening for the first in an afternoon. At the second, a call-center software vendor on a HIPAA-ready Enterprise plan, she can't find the same controls anywhere.

They aren't hidden behind a permission. Inference hooks, the Claude Enterprise feature that holds traffic for an allow or deny verdict from an organization's own AI security server, doesn't show its file settings (beta) to organizations on a HIPAA-ready Enterprise plan or to a few other organization types. These organizations also can't turn off **Check prompts and tool calls**, so her server there should handle prompts and tool calls. The first company carries a related risk: if it ever moves to that plan, it loses its file checks, and the settings page gives no notice.